`ANTHROPIC_FOUNDRY_API_KEY` is the environment variable that gives Claude Code an API key for Microsoft Foundry. To get the value, open your resource in the Microsoft Foundry portal, go to **Endpoints and keys**, and copy **API Key**. Then set the variable, replacing `your-azure-api-key` with what you copied.

Bash or Zsh:

```bash
export ANTHROPIC_FOUNDRY_API_KEY=your-azure-api-key
```

PowerShell:

```powershell
$env:ANTHROPIC_FOUNDRY_API_KEY = "your-azure-api-key"
```